An application can create a Claude Managed Agents (beta) session ahead of time and leave it waiting. Such a session is registered, but its sandbox (the container for tool execution) comes up only when the session first needs one. This deferred start is what happens when the create call includes no `initial_events`, the events used to seed a session at creation.